`devexpress-office-file-api-ai-powered-extensions` is a skill in the DevExpress Office & PDF File API plugin, which is listed in the Claude marketplace. It is for building .NET applications with the DevExpress AI-Powered Extensions for Office File API. Those extensions add NLP-powered document processing capabilities, and the plugin's listing names proofreading, translation and text transformation for Word.